**Q: We're rolling out Claude Enterprise. If someone asks later what Claude produced in a sensitive conversation, what would we have to show them?**

You would show records you were already keeping. Visibility in a Claude Enterprise rollout comes from three pieces. The Compliance API holds conversation content, plus audit log events. OpenTelemetry export shows how the Claude surfaces are running. Retention is the setting for how long content is kept.

Together they let you answer after-the-fact questions with evidence: which members touched a particular account, what Claude produced in a sensitive conversation, and how long that conversation is kept. Your other rollout decisions configure what Claude does, and these three pieces are how you determine whether those decisions are working.